One subsidiary of a sporting-goods holding company runs a product-copy generator on Claude. After enrolling in Anthropic's enterprise safeguards, its developer goes looking for a way to stop the new activity recording, while the holding company's IT team asks whether sister subsidiaries are now being recorded as well.

The recording comes from the Compliance API, which turns on when an organization gets Enterprise Frontier Safeguards (EFS, in beta on Claude Platform). In a Claude Console organization that has EFS, the customer can't turn the Compliance API off themselves. As for IT's question, having a parent organization doesn't carry the Compliance API up to that parent or across to the other organizations under it. A separate route exists, though: eligible organizations linked to the same Verification Portal profile do get it when the terms are accepted.